# Worked example: covering a second route on a Docker Compose MCP tunnel

A company runs a Claude Enterprise MCP tunnel on Docker Compose and issues the server certificate from its own certificate authority (CA). The certificate doesn't cover a new route's hostname. Adding a hostname uses the ordinary renewal procedure, the one also used ahead of expiry, and the proxy loads the result with no restart.

**1. Issue.** The operator issues `tls.crt` and `tls.key` from the CA, meeting the server certificate requirements and listing both hostnames.

**2. Check.** After an Owner confirms that the CA is active, the operator runs three OpenSSL 3 commands beside `ca.crt`, replacing the sample hostname with one of the routes' hostnames:

```bash
openssl verify -CAfile ca.crt -no-CApath -no-CAstore -x509_strict -purpose sslserver \
  -auth_level 2 -verify_hostname docs.abc123.tunnel.anthropic.com tls.crt
openssl x509 -in tls.crt -noout -ext subjectAltName
[ "$(openssl x509 -in tls.crt -noout -pubkey)" = "$(openssl pkey -in tls.key -pubout)" ] && echo "key matches"
```

The first prints `tls.crt: OK`. The second shows both hostnames as `DNS:` entries; the tunnel domain's wildcard would also have been accepted. The third asks for a passphrase, which is a failure. The operator compares both certificates with the certificate requirements, issues a new pair, and this time sees all three results, including `key matches` with no prompt.

**3. Write.** From the deployment directory of each install, with `/path/to` set to the new files' directory:

```bash
sudo cp /path/to/tls.key data/tls.key && sudo cp /path/to/tls.crt data/tls.crt
```

`cp` matters here, since a file replaced by `mv` or `install` goes unseen by the proxy.

**4. Confirm.** The `mcp-proxy` log shows the reload.